`mount_path` (`mountPath` in Java and PHP, `MountPath` in C# and Go) is the directory where a memory store appears for a Claude Managed Agents session. On a self-hosted environment (beta), your worker downloads every attached store to its `mount_path` when it claims the session's work item. The directory sits under `/mnt/memory/` and matches the one that cloud sessions use. The session's system prompt describes it to the agent. A store called "User Preferences", for instance, is placed at `/mnt/memory/user-preferences/`.